A developer scoring a travel-rebooking agent on the Claude API invented a points scheme: one point for a completed rebooking, minus one for each failed attempt along the way. The top-ranked prompt turned out to be the one that rarely attempted anything.

That winner is a degenerate policy, a behaviour that scores well without doing the task. Claude Platform's eval guidance says partial credit and penalties must not make such a policy optimal. When the penalties for trying and stumbling outweigh the reward for succeeding, "do nothing" wins.

The arithmetic shows it here. An agent that stumbles twice and then rebooks the flight earns minus one, while an idle agent earns zero. The developer should rebalance the reward and penalties so that a success reached after some stumbles outscores inaction, then confirm that "do nothing" no longer ranks first.